An MCP server answers the `initialize` handshake step with a 401, content type `application/json`, and the body `{"error":"invalid_token"}`. The stored OAuth credential also lacks a refresh token. Claude Managed Agents (beta) can report this situation when you run `mcp_oauth_validate` on the vault credential. The server's reply is recorded under `mcp_probe`, with `body_truncated: false`. The missing token shows up twice, as `has_refresh_token: false` and as `refresh.status: "no_refresh_token"`. The overall `status` is `"invalid"`, and all of these fields belong to the `vault_credential_validation` object.